**The folder trust prompt in Claude Code 2.1.326**

The folder trust prompt, which Claude Code shows at launch and in the `/cd` command, became more informative in version 2.1.326. In both places it names the project settings files that Claude Code will load. The launch version of the prompt does one thing more, marking the files that run commands.